**Lab: write the first of two configurations**

*Task.* With Anthropic's Terraform provider on the Claude API, create a workspace whose Managed Agents resources will be managed from CI.

*Constraint.* A single `terraform apply` can't do both jobs. The provider logs in before planning and its credential fixes the workspace, so that workspace must already exist at plan time. This lab's configuration creates the workspace and a federation rule, which lets CI trade its identity token for an access token. A later configuration manages the agents.

*The rule.* Assume that `anthropic_workspace.research`, `anthropic_service_account.ci` (with a developer role in the workspace) and `anthropic_federation_issuer.github` are declared.

```hcl
resource "anthropic_federation_rule" "deploy" {
  name      = "research-deploy"
  issuer_id = anthropic_federation_issuer.github.id
  match = {
    claims = {
      repository_id       = var.github_repository_id
      repository_owner_id = var.github_repository_owner_id
      ref                 = "refs/heads/main"
      event_name          = "push"
    }
  }
  oauth_scope = "workspace:developer"
  target = {
    service_account = { service_account_id = anthropic_service_account.ci.id }
  }
  workspace_id = anthropic_workspace.research.id
}
```

*Check your understanding.*

- The claims cover repository, owner, branch and event, and use IDs because a name can be reused once it is renamed or deleted. A `subject_prefix` is an option only if the issuer's subject format never varies, and GitHub Actions uses more than one format.
- The API allows `workspace:developer` or `workspace:inference` for `oauth_scope`. Rules with other scopes, such as `org:admin`, belong in the Claude Console.
- The issuer and service account IDs are references, so Terraform destroys the rule ahead of them. Neither can be archived while an unarchived rule points to it.

*Next step.* Run the second configuration with a credential for the new workspace, and set `workspace_id` in its provider block so that a credential acting elsewhere stops the provider.